`response.content` is the list of blocks that a Python app loops over to render a Claude Messages API response containing progress updates, the notes written between tool calls. For a request to a supported model such as `claude-opus-5-5`, sent with `thinking.display` set to `"updates"` and the `thinking-display-updates-2026-08-18` beta, the loop matches on `block.type`:

```python
for block in response.content:
    match block.type:
        case "thinking" if block.thinking:
            print(f"Update: {block.thinking}")
        case "tool_use":
            print(f"Tool call: {block.name}")
        case "text":
            print(block.text)
```

The first case shows the update and skips empty thinking blocks, the second shows the tool's name, and the third shows ordinary text.